**Q: I set `app.ontoolresult` and `app.ontoolinput` in my MCP App, but neither ever fires in Claude Desktop. Isn't assigning the handlers enough?**

Assigning them isn't enough, because handlers like those two are not invoked until the app is connected. An MCP App has to establish communication with Claude Desktop explicitly. In vanilla JavaScript that means calling `app.connect()`; in React it means calling `useApp()`. Order matters too: register your handlers before you connect.

```javascript
import { App } from "@modelcontextprotocol/ext-apps";

const app = new App({ name: "Order Viewer", version: "1.0.0" });

app.ontoolresult = (result) => {
  // Handle tool results
};

await app.connect();
```

If the last line is absent, the handler stays silent, and a missing `app.connect()` is also one of the usual reasons an app is invisible under its tool call.